A graduate student has a spreadsheet of scores for her first set of designed protein binders. Some columns have a well-known cut-off from a paper and others have none, and she wants to know how firmly to apply the first kind and what to do with the second.

The binder-gauntlet skill in Anthropic's anthropics/life-sciences GitHub repository addresses this at the top of its thresholds file, `references/thresholds.md`. The file tells Claude to use the listed binder-evaluation thresholds "as the literature's conventions, not as laws." Whenever Claude applies one, it is to quote the publication behind it, for example Watson et al. (Nature 2023) for monomer pLDDT > 80. Where no threshold is given, Claude is to report the value and compare it to controls or reference proteins. For the student, each cut-off therefore comes with a citation, and each remaining column is read against her controls.